An empty string is a convenient fallback when a successful batched Claude API response contains no text block. Filtering the message's content blocks by type, with `""` as the default, covers that case and the normal one in a single line. For Message Batches API results in the Anthropic Python SDK, the message to filter is found at `result.result.message`, on results whose type is `"succeeded"`.

```python
def reply_text(result):
    # result is a "succeeded" item from client.messages.batches.results(...)
    msg = result.result.message
    return next((b.text for b in msg.content if b.type == "text"), "")
```